# Briefing: browser state types in the Claude Messages API

**Subject.** The Claude Messages API defines two types for describing the condition of a browser: `BrowserStateTabEntry`, which describes an open tab, and `BrowserStateChange`, which covers tab and download events.

**Tab entries.** A `browser_state` block has an inventory called `tabs`, and every open tab reported there is one `BrowserStateTabEntry`. Its described fields are these:

- `tab_id` is the caller-assigned identifier for the tab.
- `title` and `url` describe the page currently shown. Either may be an empty string, and both being empty is legitimate for a blank tab.
- `active` marks the tab that is active after the call.

One rule governs `active`: if `tabs` is non-empty, exactly one entry is marked.

**State changes.** A `BrowserStateChange` is always one of four types. One concerns tabs and three concern downloads:

- `BrowserStateChangeTabOpened`
- `BrowserStateChangeDownloadStarted`
- `BrowserStateChangeDownloadCompleted`
- `BrowserStateChangeDownloadFailed`

**Related tools.** Three tools in the browser toolset inspect or alter the set of open tabs. Calling `list_tabs` gives the tab_id, title and URL of each open tab. Calling `new_tab` opens an empty tab and hands back its tab_id. Calling `close_tab` with a `tab_id` closes that tab, and its input is a single field (the value here is illustrative):

```json
{ "tab_id": "tab_c" }
```